**Is one retry handler enough for every memory 409?**

*I wrapped all my Claude Managed Agents memory writes in "on 409, re-read and retry". A teammate says that's wrong. Isn't a conflict just a conflict?*

Your teammate is right, because the host-side memory calls (public beta) return two different `409` errors.

`memory_path_conflict_error` means the target `path` is already occupied. It comes from `memories.create`, or from a rename through `memories.update`. Retrying with the same path doesn't address it, so pick another path or update the memory that is already there.

`memory_precondition_failed_error` means the `content_sha256` precondition you passed to `memories.update` did not match the memory's current content hash. This is the error your handler suits: re-read the memory and retry against fresh state.

Branch on which error you received, since the status code is the same for both.